**A 400 that may have begun an irreversible removal in the Claude API**

A 400 response does not always mean that nothing happened. When a caller tries to delete External Storage (a bucket registered from the organization's own cloud account) whose status is `draining`, the request may have begun a removal that cannot be reversed. Fetching the storage and reading `status.removal_started` settles the question: a value of true means that a later repeat of the delete will finish it. This behavior belongs to the Claude API's `DELETE /v1/organizations/external_storage/{external_storage_id}` endpoint, called Delete External Storage in the beta reference.